The `anthropic-version` header is required on every Admin API request, including the user-management calls that list members, send invites and manage groups in a Claude Enterprise organization. Developers who use the SDK or the `ant` CLI do not add it by hand. Once the `ANTHROPIC_API_KEY` environment variable holds the Admin API key, both tools send the key and the version header automatically. In Python, the client is therefore built with no arguments:

```python
import anthropic

# ANTHROPIC_API_KEY is set to the Admin API key
client = anthropic.Anthropic()
```